An organization on Claude Desktop on 3P can attribute cost at its gateway or provider, even without a collector, by having model requests from tagged chats, tasks, and Code sessions include a line like `X-Client: Acme`. Code sessions started by a launcher are the exception and omit it. Because users pick the value, it must not decide access, and the name must not be one carrying a credential, like `Authorization`. In Claude Desktop 19.28495.1 or later, the usage tag (beta) field that turns this on is `header`, as in `"header": "X-Client"`.